The owner of a tabletop game shop wants his site to feel like a fantasy adventure but lacks the vocabulary of a designer. Anthropic's November 12, 2025 article "Improving frontend design through Skills" says Claude has a rich understanding of popular themes, so naming a well-known aesthetic communicates the intended look. Its example prompt fits his shop:

```
<always_use_rpg_theme>
Always design with RPG aesthetic:
- Fantasy-inspired color palettes with rich, dramatic tones
- Ornate borders and decorative frame elements
- Parchment textures, leather-bound styling, and weathered materials
- Epic, adventurous atmosphere with dramatic lighting
- Medieval-inspired serif typography with embellished headers
</always_use_rpg_theme>
```

The prompt names the theme first and then spells out color, borders, textures, lighting and type in plain words. In Anthropic's demonstration it produced an RPG-themed UI.